Lena by Extuitive, a Claude marketplace plugin for advertising on Meta (Facebook and Instagram), has a set of features that its listing groups under "Build and launch." It can create five kinds of objects: campaigns, ad sets, ads, ad creatives and custom audiences. It can also search targeting and estimate reach. When one creative exists in multiple aspect ratios, Lena can group those versions into one ad.